**`AnthropicIoException` versus `AnthropicIOException`**

`AnthropicIoException` is the Anthropic Java SDK's exception for a network failure during a Claude API call, and `AnthropicIOException` is the C# SDK's. A single letter's case separates them: Java writes "Io" and C# writes "IO". The other SDKs use a different stem for the same condition, with `APIConnectionError` in Python, TypeScript and Ruby and `APIConnectionException` in PHP.